**Where Claude Platform trace data lives, and under which terms**

OpenTelemetry spans on Claude Platform travel by two routes. API spans are produced by the Claude API and delivered to a destination, which is the OTLP endpoint that an organization registers. SDK spans come from the client and go directly from the developer's environment to the developer's exporter. Once delivery is complete, the chosen service holds the data. It is then outside Anthropic, and that service's retention rules and access controls govern it.

Zero data retention (ZDR) follows an inheritance rule: a span is as eligible as the feature that produced it. API tracing is eligible on `/v1/messages`, with restrictions that apply to Covered Models. Claude Managed Agents isn't eligible for ZDR, so the spans that it produces aren't either.

HIPAA is a separate status. API tracing is not HIPAA eligible, although HIPAA organizations can export metadata.

Such restrictions can be visible in the traces themselves. A destination has a content mode, and **Full content** is the setting under which one would expect prompts and responses in the spans. If spans arrive without them despite that setting, the organization might have a HIPAA or FERPA data-handling restriction with Anthropic.

| Question | Answer |
| --- | --- |
| ZDR for tracing of `/v1/messages`? | Eligible, with restrictions for Covered Models |
| ZDR for Managed Agents? | Not eligible |
| HIPAA? | Not eligible; HIPAA organizations can export metadata |
| Holder of delivered data? | The service that you chose |